A teaching assistant named Hana is preparing lab machines for a workshop in which students build MCP (Model Context Protocol) servers in Python. Her setup checklist so far covers only Python, since every line the students write will be Python, and she assumes nothing else is required for trying the servers in a browser.

One item is missing. The students will test with the MCP Inspector, the browser-based debugging tool that the Python MCP SDK includes, and the inspector needs Node.js 22.19 or later. Hana should install a Node.js release at or above 22.19 on each machine and upgrade any older copy. Once Node.js is in place and the project's Python environment is active, each student can start the inspector with:

```
mcp dev mcp_server.py
```